A community radio station wakes a script whenever its playlist-reporting agent starts, but the script's loop has no natural end. The volunteer maintaining it has bolted on a counter that quits after several empty checks.

The work poller in Claude Managed Agents can end the loop itself. The poller is the SDK helper, `client.beta.environments.work.poller`, that claims queued items for a self-hosted sandbox, where your worker runs the agent's tools. To drain after a `session.status_run_started` webhook, use these settings:

```python
block_ms=None, reclaim_older_than_ms=2000, drain=True, auto_stop=False
```

```typescript
blockMs: null, reclaimOlderThanMs: 2000, drain: true, autoStop: false
```

In the Python names, `block_ms=None` makes polling non-blocking and `drain=True` stops the poller when the queue is empty, so the counter can go. `reclaim_older_than_ms` re-claims items leased to a dead worker. `auto_stop` is off because `handle_item`, which services each claimed item, force-stops the item itself.